**`SDL_CreateTexture` in the Zoom SDL2 renderer example**

`SDL_CreateTexture` builds the texture that holds video frames in `SDL2VideoRenderer`, the SDL2 example from the Zoom plugin's Video SDK Linux guide. It is called with the pixel format `SDL_PIXELFORMAT_IYUV` and the access mode `SDL_TEXTUREACCESS_STREAMING`. The call runs when no texture exists yet, and again whenever the stream's width or height changes, in which case the old texture is destroyed first.

```cpp
if (!texture_ || width_ != width || height_ != height) {
    if (texture_) SDL_DestroyTexture(texture_);
    texture_ = SDL_CreateTexture(renderer_, SDL_PIXELFORMAT_IYUV,
                                SDL_TEXTUREACCESS_STREAMING, width, height);
    width_ = width;
    height_ = height;
}
```